Priya manages product legal work and wants fewer matters sent up to her general counsel, but she has no wish to open a configuration file and hunt for the right table. Her team uses the Product Counsel Plugin (product-legal) from Anthropic's claude-for-legal repository, which keeps its settings in a practice profile created by the cold-start-interview skill.

According to that skill's closing note, she can make the change in plain language. The note offers two patterns that a user can always say:

- "update my playbook to prefer X"
- "change my escalation threshold to Y"

X and Y stand for the preference or threshold she wants. The relevant skill then writes the change, so Priya doesn't have to edit anything by hand. For her goal the second phrasing fits, with her new threshold in place of Y.